A freelance web developer switches between client calls and Claude Code sessions in the terminal. Her conversations usually reach around 150K tokens, and she has noticed that they are never summarized while she is away. She would like smaller conversations such as hers to qualify.

Claude Code's idle compaction summarizes a conversation after about 54 minutes idle, just ahead of the one-hour prompt cache expiry, so that the next message doesn't have to reprocess all of it. It has a minimum size of 200K tokens, which her sessions don't reach. One variable moves that minimum:

```
CLAUDE_CODE_IDLE_COMPACT_MIN_TOKENS
```

She can use it to change the number of tokens a conversation needs before idle compaction applies. The variable needs Claude Code 2.1.290 or later, so she should confirm her version first.